**Q: I'm new to estimating and curious how Anthropic's manufacturing plugin thinks about quoting. Why is it treated as such a hard job?**

The `quote-build` skill in the Claude for Manufacturing plugin describes pricing a make-to-order job as two stages: building up a cost, and then applying commercial judgment to it. Its explanation of the difficulty is that every job is priced fresh. In its words, that is "why quoting is skilled, slow, expert work — and why the estimator is usually the bottleneck."

The two stages appear in how the skill instructs Claude to work. The cost is assembled from material, labor, machine, setup, outside processing and tooling, and margin is then shown on a line of its own.